A real-estate listing service has a customer whose infrastructure team asks what would be left behind if five of Anthropic's roles were torn down: would the other two linger? In the seven-role Terraform setup file for a customer-held Amazon S3 bucket with Enterprise Frontier Safeguards (EFS) on Claude Platform, they would not. The five roles for retained data live in `aws_iam_role.anthropic`. The transcripts and review roles have their own resource, which depends on the bucket policy and on those five:

```hcl
resource "aws_iam_role" "transcripts_and_review" {
  for_each   = local.transcripts_and_review_roles
  depends_on = [aws_s3_bucket_policy.retention, aws_iam_role.anthropic]

  name        = "anthropic-efs-${local.role_digest}-${each.key}"
```

A destroy of the other five removes these two as well. When the team looks for them by name, they are `anthropic-efs-<role_digest>-transcripts` and `anthropic-efs-<role_digest>-review`, where the middle part is the file's `local.role_digest` value.